**Letter to a new teammate estimating Claude API input cost**

You mentioned that you have no credential for the Usage and Cost Analytics API. Individual accounts have none at all, and traffic on a cloud platform may fall outside those reports. In either case the fallback is to open the code that assembles Claude API requests and estimate from what it sends. Here is the order I work in.

Begin with the prefix, which is the system prompt plus the tool schemas. Write down how large each one is. Then read the string templates for anything that changes per call, such as a timestamp or a request ID spliced into the prompt. For the tools, count the schema tokens and ask whether every request has a use for every tool, or whether the whole set is attached out of habit.

Next, hunt for bulk. It tends to arrive by three routes. A product manual or other documentation may be pasted into each request. Images, PDFs and big files may go in at full size. In an agent loop, large tool results may stay in the context turn after turn, so note how deep the loop runs as well.

Finish with caching, where the code gives you only half the answer. Find any `cache_control` breakpoints, the markers that set up prompt caching. Then look at what real responses report in `cache_read_input_tokens` and `cache_creation_input_tokens`. If the application already logs `response.usage`, ask for a representative day of it, which turns your guesses into measurements at no API cost.